**`narrative.md` looks different from yesterday. Did something clobber it?**

*I assumed both markdown files in my hillclimb folder were static docs.*

Nothing broke. In the default layout for `/claude-api hillclimb`, the loop that tunes a Claude-powered app against an eval, `narrative.md` is a running executive summary written by the model. It is rewritten after every round, and a final version is produced when the loop wraps up, so expect its contents to change.

The other file has a different job. `metrics.md` is a free-text rubric in markdown that explains what each metric means, for instance what counts as `pass` or how `quality` is judged. The full viewer for the report renders it. Read `narrative.md` for where the run stands and `metrics.md` for how to interpret its numbers.